Two engineers on a fitness-class app for Windows disagree. One wants Zoom to draw the main view because that is easy, and the other needs the instructor's unprocessed frames. They assume that one of them has to give way.

The Zoom Meeting SDK for Windows supports both in one application, an arrangement that the partner-built Zoom plugin's Meeting SDK (Windows) skill in anthropics/knowledge-work-plugins calls hybrid. The skill gives the steps for combining them. The app initializes with `ENABLE_CUSTOMIZED_UI_FLAG`, which turns on Custom UI mode. It creates an `ICustomizedVideoContainer` for the main view, where the SDK renders and the app handles layout. It also calls `createRenderer()` plus `subscribe()` for raw data on specific users, here the instructor.

SDK rendering and raw-frame capture can run simultaneously. Raw frames still depend on `StartRawRecording()`, which must be called before they flow.